`allowedWorkspaceFolders` makes file operations in a Claude Desktop SSH remote session depend on a check by Claude Desktop. When the setting is in use and the app is disconnected, a file read, search, or edit waits up to 10 minutes and then fails. The exception is when the Claude Code engine on the host checks the path itself.